Joining a meeting that has a password through Zoom Meeting SDK Web Component View means passing that password to `client.join()`, the method of the embedded client that enters a meeting. Letter case matters in the key's spelling, and the partner-built Zoom plugin for Claude calls attention to it in its Component View skill. The key has no capital letters: it is `password`.

```javascript
await client.join({ signature, sdkKey, meetingNumber, userName, password });
```